A cloud cost manager, Wanjiru, had her administrators restrict which API providers engineers may use with Claude Code. Now she wants a weekly count of sessions blocked by that restriction, and she has been collecting it by asking team leads.

Claude Code's OpenTelemetry export records it. When a managed settings policy stops a session, Claude Code sends `claude_code.managed_settings_resolved` with trigger `refused` and an `error.type` giving the cause. The value `"provider_not_allowed"` means the session would have used an API provider that the managed `allowedProviders` list doesn't allow, or would have sent a provider's traffic to a host that the list doesn't allow. Counting events with that value gives her number.

Two limits apply to the count. This value requires Claude Code v2.1.285 or later, and Claude Code doesn't export the refusal event from an interactive session in an untrusted folder.